`content_size_bytes` and `content_sha256` are fields of the `BetaManagedAgentsMemory` object, which represents a text document in a memory store and is returned by the beta Update a Memory endpoint on Amazon Bedrock. Both fields are always set, including under `view=basic`, where `content` itself is `null`. They let a client detect that a memory changed without fetching its content.